An online chess club is wiring up a login button for members with Claude accounts. The setup form of its authentication library has blank fields asking where to send the member for approval and where to obtain tokens.

Signing in with Claude, currently a beta, uses three endpoints on `auth.claude.com`:

| Discovery field | URL |
| --- | --- |
| `authorization_endpoint` | `https://auth.claude.com/oauth/authorize` |
| `pushed_authorization_request_endpoint` | `https://auth.claude.com/v1/oauth/par` |
| `token_endpoint` | `https://auth.claude.com/v1/oauth/token` |

The authorization endpoint is the base of the authorization URL. The pushed authorization request (PAR) endpoint accepts the authorization parameters in a request body and returns a `request_uri`. Token requests go to the token endpoint.

The paths are easy to mistype: the PAR and token URLs contain `/v1`, while the authorization URL does not. All three also appear in the discovery document at `https://identity.anthropic.com/users/.well-known/openid-configuration`.